**Launching programmatic calling for our billing tool next sprint. Anything to do beforehand, and what should we instrument?**

Beforehand, test the billing tool independently, so you know it works before Claude starts calling it from code. Programmatic tool calling on the Claude API has Claude write code in a code execution container (`code_execution_20260120` or later) that invokes your tools, and a tool already verified on its own is one less suspect when something fails.

For instrumentation, log all tool calls and their results so you can follow the flow through a run. When debugging, check the `caller` field on a call to confirm it was a programmatic call. Watching container IDs also shows whether containers are being reused properly.